**Anatomy of one `mcp_servers` object**

An object in `mcp_servers` defines exactly one connection between a Claude Managed Agents (beta) agent and a Model Context Protocol (MCP) server:

```json
{"type": "url", "name": "github", "url": "https://api.githubcopilot.com/mcp/"}
```

`type`, `name`, and `url` are all required, and `"url"` is the only value that `type` may have. Authentication tokens are not provided here; credentials arrive at session creation through a vault registered earlier. Server URLs are replaced by AgentCore Gateways on Amazon Bedrock.